**`input_transformations` across three requests**

`input_transformations` stays empty for the first two responses of a three-turn `claude-opus-5-6` session that sends `"drop_block"` and the `thinking-binding-controls-2026-08-01` beta header. If a `system` prompt is added only on the third request, that response reports two entries, shown here as type, path and reason:

```text
thinking_dropped messages.1.content.0 prefix_binding_mismatch
thinking_dropped messages.3.content.0 prefix_binding_mismatch
```

Expect fewer if Claude skipped thinking on a turn. With `prefix_mismatch_behavior` set to `"error"`, the Claude API returns the 400 error for the third request instead.